**How should I debug a failed EFS CloudFormation deploy? Is `--debug` the way to go?**

*My habit with the AWS CLI is to rerun with `--debug` and send the log to support. The failure isn't the `Fn::Select` one.*

Skip `--debug` on every command here, because that output can contain your AWS session token.

For customer-owned storage in Enterprise Frontier Safeguards (EFS, in beta), you have two ways to find why a CloudFormation deploy failed. The **Create in AWS** step of the Claude Console's **Connect storage** dialog lists two read-only commands beneath the deploy command, and you can run those. Alternatively, look at the stack's **Events** tab in the AWS CloudFormation console. If neither makes the cause clear, pass all of the output to your Anthropic account team.